At a craft brewery group, every developer logs in through an OIDC provider, and IT wants access to Claude to follow those same logins. The team is building a tasting-notes writer for taproom menus and wonders where AWS learns which login system to trust.

Claude in Amazon Bedrock handles this with IAM assumed roles, its path for identity-federated access. An administrator creates an IAM role scoped to the Claude models the team uses and names the identity provider in the role's trust policy. The provider can be SAML, OIDC or AWS Identity Center, so the brewery's setup qualifies. The role's permissions policy grants `bedrock-mantle:CreateInference` only on the allowed model ARNs.

Sessions on this path last 12 hours at most. If the menu writer later needs long-lived access, the recommended path is a Bedrock service role with AWS-managed keys.